A busy general counsel complains that the weekly regulatory summary is too long. His regulatory counsel would like to trim it but fears losing track of minor items that might matter later.

The regulatory-legal plugin in Anthropic's claude-for-legal repository handles this through the materiality threshold, the setting that decides which regulatory changes are significant enough to surface. According to the plugin's customize skill, tightening it has this effect: "`/reg-feed-watcher` digest will be shorter — items below the new threshold will drop from the weekly digest but stay searchable."

The dropped items are therefore still available by search. The counsel runs `/regulatory-legal:customize`, picks Materiality threshold, reviews the current value, gives the tighter one and confirms before it is written to the config.